**Anything I need to click so my scheduled tasks survive the Claude Desktop move to Claude Enterprise? I'm on a Mac.**

Watch for two prompts. The first comes when you sign in to your company's Claude Enterprise organization after IT moves Claude Desktop off the cloud provider. If macOS asks for access to Documents, allow it, because that access lets your scheduled tasks migrate.

The second comes after the migration and isn't specific to Macs. When one of your migrated scheduled tasks asks to use a tool, choose **Allow for all scheduled runs**. Scheduled tasks come across switched on or off as they were before, except Code tasks in untrusted folders, which don't migrate automatically.